In the Python SDK, `AnthropicVertex` takes a project ID and a region, and it replaces `AnthropicGoogleCloud` when you migrate from Claude Models on Google Cloud (Anthropic managed) to Claude Models on Google Cloud (Google managed).

```python
# Before: Anthropic managed
from anthropic import AnthropicGoogleCloud

client = AnthropicGoogleCloud()
```

```python
# After: Google managed
from anthropic import AnthropicVertex

client = AnthropicVertex(project_id="MY_PROJECT_ID", region="global")
```

Put your own project ID in place of `MY_PROJECT_ID`. The value `"global"` selects the global endpoint. Messages API calls remain as written, apart from IDs of models earlier than Claude 4.6 and features that the Google managed offering does not support.